**Q: A colleague's Claude Desktop config uses `external-idp` for gateway sign-in, while ours uses `interactive` plus `inferenceGatewayOidc`. Is ours obsolete? Should I migrate the fleet now?**

Yours still works, and the two forms are equivalent. `inferenceCredentialKind: "external-idp"` is the **Identity provider sign-in (OIDC)** credential kind, and it pairs with the keys `inferenceIdpOidc` and `inferenceIdpAuthFlow`. Amazon Bedrock identity provider sign-in uses those same keys, so you may come across them there too.

Whether to switch depends on app versions. Keep `interactive` with `inferenceGatewayOidc` until every device runs Claude Desktop 2.7032.0 or later. After that point you can write the `external-idp` form.